Tracking which nonconformance reports (NCRs) are still open at a site is the job of the Quality Register, where every row carries the key `<site>_<ncr_ref>`. A row is set to closed, and the register republished, when a user asks for it with a request like "close NCR-2026-0141," since the decision to close belongs to the user. Maintaining this register falls to the `ncr-writeup` skill in the Claude for Manufacturing plugin from Anthropic.